**Reference materials and assets in a Claude skill**

Reference materials and assets are files a Claude skill includes when instructions alone aren't enough. They cover brand assets (font files, logos, color palettes, design templates), reference documents (policy guides, workflow procedures, database schemas), templates, data files (CSV lookup tables, JSON configurations, pricing databases), and media files. Upload them while creating the skill. Claude determines whether to embed guidance in the SKILL.md instructions or bundle it as a reference file.